**Why in-chat apps differ between services in Claude**

One service's app in a Claude conversation may let a user check off a task while another's lets them filter a list or send a drafted message. The variation exists because every developer builds their own app. These apps can be used on the web at claude.ai, in the Claude desktop app, and on phones through Claude for iOS and Claude for Android. The feature that supplies them on all of those platforms is the interactive connector.